**Waiting on you doesn't keep a call open**

Needing your answer gives a call no protection once its script is gone. With async tools in Claude Managed Agents (beta), the server ends a script if, for example, you interrupt the agent, the agent ends it, or it can't be resumed. The same happens when a thread's open scripts exceed their shared memory limit, when a rule at the budget cap applies, when an error ends the scripts, or when a non-budget stop fails the thread of a workflow run. Every call still open in that script becomes a closed call.